**Exact payload for approving or rejecting a paused tool call in Managed Agents?**

Send a `user.tool_confirmation` event to the session. A paused call in Claude Managed Agents (beta) is a tool-use event showing `"evaluated_permission": "ask"`. Copy that event's `id` into `tool_use_id`, and set `result` to `allow` or `deny`. With curl:

```bash
curl -X POST https://api.anthropic.com/v1/sessions/$SESSION_ID/events \
  -H "Content-Type: application/json" \
  -H "x-api-key: $ANTHROPIC_API_KEY" \
  -H "anthropic-version: 2026-10-21" \
  -H "anthropic-beta: managed-agents-2026-04-01" \
  -d '{
    "events": [
      {
        "type": "user.tool_confirmation",
        "tool_use_id": "sevt_abc123",
        "result": "deny"
      }
    ]
  }'
```

This request rejects the call whose event ID is `sevt_abc123`. Swap in `"allow"` to approve it. The shape applies to paused `agent.tool_use`, `agent.mcp_tool_use` and `agent.custom_tool_use` events alike.